A program manager at a city government is setting next quarter's schedule. He assumes that because his organization already has an account in Amazon's government cloud, his team can start using Anthropic's most advanced security model on the first day.

That assumption is unsafe. Access to Claude Mythos 5.2 in AWS GovCloud (US) is limited to organizations verified through Anthropic's Cyber Verification Program (CVP), and those organizations must also meet additional eligibility requirements. Anthropic's announcement of November 30, 2026 states the outcome plainly: "Not every applicant will qualify."

Anthropic's stated reason for the limit is to keep advanced capabilities in the hands of defenders. The manager's schedule therefore depends on an application, which an account owner or admin submits through CVP, and on whether the organization is verified and found eligible.